**How can I recognize a domain entry among stored Claude Tag responses?**

*We dump raw API JSON into one table. I want to pick out domain entries and see when each last changed.*

Filter on `type`, which is always `bundle_domain` for a domain entry in the Claude Tag API (beta, available to Claude Enterprise organizations only). The `id` gives a second clue, since it starts with `apr_`.

For timing, `updated_at` records the last change and `created_at` records when the entry was added. Both are RFC 3339 timestamps.

The rest of the object consists of `match` and `action`, the same fields used when adding an entry, along with `bundle_id` for the Bundle's ID, `match.condition` for an extra condition on the request, and `read_only`, a Boolean that is `true` for a read-only entry.